Darnell manages maintenance for an apartment company and has a folder of equipment manuals and repair procedures. He wants an AI agent to be able to look things up in them, but a developer friend warned him that preparing documents for that usually takes a good deal of custom code.

Meko, a data-persistence cloud platform available as a plugin in the Claude marketplace, lets users upload documents into a hosted knowledge base. Hosted means the user does not run the store themselves. Meko says that uploading this way spares users from writing complex data pre-processing pipelines, the code that would otherwise get raw files ready for use. For Darnell, the step is to upload the manuals to Meko's knowledge base. The plugin's tool list includes knowledgebase_search, and knowledge base documents are one of the three kinds of context Meko keeps, with agent memory and conversations.